**Q: I'm browsing the Zoom plugin in Anthropic's knowledge-work-plugins repo and found a RUNBOOK.md in the meeting-sdk folder. Every skill has to ship one of those, right?**

No. The file at `skills/meeting-sdk/RUNBOOK.md` in the partner-built Zoom plugin says of itself that it is an operational convention, recommended but not a required skill file. The standard entrypoint for an agent skill is `SKILL.md`, which the runbook also describes as a navigation convention for larger skill docs.

The file is titled "Meeting SDK 5-Minute Preflight Runbook." It is a checklist to work through before deep debugging, and its purpose is to catch high-frequency Zoom Meeting SDK failures quickly, such as signature problems, mode mismatches and routing errors.